**Exit code 2 as a release block**

Exit code 2 from a hook script stops Claude's action and passes the message written to stderr on to Claude. A release gate can use it in two situations. One is a failure to read the command with `jq -er '.tool_input.command'`. The other is an unauthorized production deploy, matched case-insensitively through `shopt -s nocasematch`:

```bash
if [[ "$cmd" == *"deploy"* && "$cmd" == *"production"* ]]; then
   if [ -z "$RELEASE_APPROVAL" ]; then
     echo "Production deploys need a release authorization." >&2
     exit 2 # exit 2 blocks the action; the message goes to Claude
   fi
fi
```

Every other case ends in exit 0. This logic is `production-gate.sh` from Anthropic's "The AI-native SDLC playbook".